The `campaign-html-template` skill belongs to the Email Template Design – Automations.app plugin in the Claude marketplace. It creates responsive email templates of five types: announcement, launch, promotion, seasonal and holiday. The plugin's listing attaches a condition to this work, saying that the skill creates the templates "without fabricating offers, dates or urgency."